**`DenyUsers claude` on a Claude Code runner VM**

`DenyUsers claude` is the SSH server setting that refuses the `claude` account, which is the user that a Claude Code self-hosted runner runs as in the example Linux VM setup for the self-hosted Agent Proxy (public beta). It is needed if the VM runs an SSH server. Write it to its own configuration file:

```bash
echo 'DenyUsers claude' | sudo tee /etc/ssh/sshd_config.d/claude-runner.conf
```

The command is for Debian or Ubuntu on x86-64, and the setting is part of the VM image.